Teachers who use a gradebook helper each hold a personal token for their school's learning system. The prototype pastes that token into the agent's instructions, and the developer wants a proper place for it now that many teachers are signing up.

Vaults are the Claude Managed Agents feature for this. A developer authenticates with vaults when a session needs per-user credentials, and registers those credentials when creating the session. In the gradebook helper, the step therefore belongs in the code path that opens a session for a given teacher: that teacher's credentials are registered at creation, in place of the pasted text.

Managed Agents is in beta on the Claude API, Claude Platform on AWS and Claude Models on Google Cloud (Anthropic managed), and it uses the `managed-agents-2026-04-01` beta header.